Tomasz forwards deployment alerts to Claude and labels each one with a run number under the name `run-id`. The alert text arrives and so does the severity label, but the run number is missing, and nothing reports a problem.

The cause is a naming rule in Claude Code channels, the research preview feature in which an MCP server pushes events into a session. Each entry in the `meta` param of a `notifications/claude/channel` event becomes an attribute on the `<channel>` tag that Claude reads. The keys must be identifiers made only of letters, digits, and underscores. A key containing a hyphen or any other character is silently dropped. Renaming the key in his TypeScript server fixes it:

```ts
meta: { severity: 'high', 'run-id': '1234' }  // run-id is dropped
meta: { severity: 'high', run_id: '1234' }    // both arrive
```

Team and Enterprise organizations must explicitly enable channels.